Course codes at a community college are four capital letters and three digits. The developer of its enrollment helper gave the lookup tool a sample call, sent a request, got no error and concluded that the sample was correct.

```json
{
  "name": "find_course",
  "description": "Look up a course by its code",
  "input_schema": {
    "type": "object",
    "properties": {"code": {"type": "string", "pattern": "^[A-Z]{4}[0-9]{3}$"}},
    "required": ["code"]
  },
  "input_examples": [{"code": "bio-101"}]
}
```

The sample breaks the schema. `input_examples` holds the sample inputs that show Claude how to call a tool, and the Claude API usually returns a 400 for an invalid one, but not always. A schema that uses `pattern` is one case where the check may not run, so an accepted request proves nothing about the example.

The fix belongs in the application: validate every example against `input_schema` before sending the tool definition. Here that check flags `bio-101`, which the developer replaces with `BIOL101`.